**A wide dashboard in a narrow conversation**

Oleg's company sells a production-scheduling tool with a broad timeline of machines and shifts. His MCP App loads the tool's website as an embedded site, meaning inside an `<iframe>` in the app's view in Claude. It loads correctly, but plant managers say the timeline is cramped. Oleg tried adding a button on the site that calls `Element.requestFullscreen()`.

That workaround is the wrong one: developers should plan for `Element.requestFullscreen()` to fail, both in views and in embedded sites. A `window.open()` call or a `target="_blank"` link from the site won't open a larger tab either, because the site inherits the view's sandbox. The fitting option is to show the MCP App in Claude's side panel or full screen, which gives the embedded site more room than the conversation offers.